Two browser tabs are open on the screen of a developer who is adding account login to a code-review bot. One lists the general OAuth values for Claude Platform. The other is specific to signing people in, and on one point they seem to say different things.

Claude Platform OAuth (a beta in which endpoints, parameters and behavior can change) has a rule for this case. The general "OAuth endpoints and parameters" reference lists the values that requests use, in request order. A sign-in request uses the "Sign-in scopes, tokens, and claims" reference in addition to it, and not as a replacement. Where the two differ, the sign-in reference takes precedence for sign-in requests. He keeps both tabs open and follows the sign-in page on the disputed point.